After a Friday configuration change, a data engineer at a retailer notices that his collector has stopped receiving Claude API spans. He had switched the collector from "all workspaces except these" to "only these", expecting the existing list to carry over. His update contained this:

```json
{"workspaces": {"type": "include"}}
```

The cause lies in how a Claude API telemetry destination, a registered OpenTelemetry endpoint, handles a change of the `workspaces` type. When an update changes `type` and leaves `workspace_ids` out, the new list starts empty. After a change to `include`, an empty list means that the destination covers no workspace until one is added. After a change to `exclude`, an empty list excludes nothing, so the destination covers every workspace.

He fixes it by sending the IDs along with the type:

```json
{"workspaces": {"type": "include", "workspace_ids": ["wrkspc_..."]}}
```